**Q: When the Claude Cookbook RAG example embeds a chunk, is it just the body text, or does the heading go in too?**

Both go in. In the Claude Cookbook's retrieval augmented generation (RAG) guide, published July 2, 2024, the `load_data` method of the Python `VectorDB` class (the guide's in-memory vector database) builds one string per chunk that puts the heading before the text:

```python
texts = [f"Heading: {item['chunk_heading']}\n\n Chunk Text:{item['text']}" for item in data]
```

Those combined strings are what get embedded, so every record you load needs a `chunk_heading` field and a `text` field. The original chunk records are kept alongside the embeddings as metadata (`self.metadata = data`), which means a search result gives you back the source record rather than the formatted string.